For Agent Detection & Response (ADR) aimed at AI agents, the Claude marketplace lists a plugin named Gen Sage. The full description on its page reads "Safety for Agents - Agent Detection & Response (ADR) for AI agents", which is how the listing itself characterizes the plugin. Anyone looking for it can find the page at claude.com/marketplace/plugins/gen-sage, where Gen Sage is marked "Anthropic verified".